**Reply to a teammate: "My EFS test call errored twice, with different codes"**

You hit both setup errors for Enterprise Frontier Safeguards (EFS, in beta) on Claude Models on Google Cloud (Google managed), and they point at different layers.

The first, `storage_bucket_required`, concerns our side as the platform. Check two things: that the bucket saved for the region you called is active, and that EFS was turned on for the Google Cloud project.

The second, `storage_not_approved`, concerns the end customer's user profile, the record whose ID starts with `uprof_` and goes on every request we make for them. The request has to name a profile that is active. Look it up with the Python SDK:

```python
import anthropic

client = anthropic.Anthropic()
profile = client.user_profiles.retrieve("uprof_011CZkZCu8hGbp5mYRQgUmz9")
print(profile.programs)
```

Read `programs.efs.status`, spelled `Programs.Efs.Status` in C# and Go. If it says `pending`, check again later. If it says `rejected`, this end customer can't use EFS. If it says `active` and you created the profile moments ago, give it time, because a new profile can need a minute or more to reach Google Cloud. This lookup belongs before the first request, so please move it there in your script.

Once the call goes through, one check remains before real traffic. Confirm that the test reached our bucket:

```bash
gcloud storage ls --long --recursive gs://YOUR_BUCKET_US/slab/
```

Expect a new file in the listing within a few minutes of the request.